**Q: I'm new to government tech and keep seeing "FedRAMP" in Anthropic's post about Claude on Vertex AI. What is it?**

FedRAMP stands for the Federal Risk and Authorization Management Program. It provides a standardized approach to security assessment for federal cloud services. The term appears in Anthropic's post because, on April 2, 2025, the company announced that Claude models were authorized for FedRAMP High workloads through Google Cloud's Vertex AI platform. Anthropic said this allowed federal agencies to use Claude in environments authorized up to FedRAMP High while maintaining compliance requirements for sensitive unclassified data. In short, FedRAMP is the program that standardizes how the security of federal cloud services is assessed, and FedRAMP High is the authorization Claude on Vertex AI received.